A subtitle-review tool is pinned to `claude-opus-4-5-20251101`, with a lighter pass on `claude-sonnet-4-6`. Its developer wants to stop re-uploading long review chats and fears that only the newest models allow it.

Both models support message threads, the beta Claude Messages API feature (header `message-threads-2026-08-12`) in which turns after the first send only new messages. The supported models in these three families are:

- Opus: `claude-opus-5-6`, `claude-opus-5-5`, `claude-opus-5`, `claude-opus-4-8`, `claude-opus-4-7`, `claude-opus-4-6` and `claude-opus-4-5-20251101`
- Sonnet: `claude-sonnet-5-6`, `claude-sonnet-5-5`, `claude-sonnet-5` and `claude-sonnet-4-6`
- Haiku: `claude-haiku-5-5` and `claude-haiku-4-5-20251001`

The tool can keep its current model names. It adds `"thread": {"type": "create"}` to the first request of a review and uses `"thread": {"type": "continue", "previous_message_id": "<previous id>"}` on the turns that follow.